**`configs` on `browser_toolset_20260801`**

In the Claude API beta Messages endpoint (POST `/v1/messages`), `configs` is an optional, nullable object on the browser toolset `browser_toolset_20260801`. The toolset is one nameless `tools[]` entry that declares the browser tool family, whose parts are called members. `configs` holds sparse overrides keyed by member name, such as `navigate`, `screenshot` or `left_click`. Every member key is optional and accepts null. A member whose key is missing runs with its defaults. Omitting `configs`, passing null and passing `{}` all mean the same thing.

```json
{"type": "browser_toolset_20260801", "configs": {}}
```